Three supplier emails are all stuck for the same two reasons, and one has an extra problem of its own. A busy procurement supervisor wants to see that quickly without mistaking any draft for ready.

Claude for Manufacturing's `supplier-quote-request` skill states a condition that holds every draft once, in a notice above the drafts: "Held, all three drafts: no contact email on file; no response date in the package."

Each draft then gets one short status line above its block, "Held: the shared conditions above", plus any condition that belongs to that supplier alone, such as "and Example Plating is not confirmed approved for black oxide".

A supplier-specific condition sits only beside the drafts it affects and never in the shared notice. Moving a condition into the notice never makes a draft look cleared, because every held draft still says it is held.